4096 characters is the message limit applied in the Zoom chatbot example that ships with the partner-built Zoom plugin for Claude (repository anthropics/knowledge-work-plugins). Before text is cut to that length, leading and trailing whitespace is trimmed and control characters are removed with a regular expression:

```javascript
return message
  .trim()
  .replace(/[\x00-\x1F\x7F]/g, '')
  .substring(0, 4096);
```

A value of any type other than string skips these steps and becomes `''`. The helper responsible for this cleanup is named `sanitizeMessage`.